**I'm new to the humanitarian sector. What does a "Technology for Programs" team do at the International Rescue Committee?**

Kristy Crabtree, who leads technology for programs globally at the International Rescue Committee (IRC), explained it in a Q&A with Anthropic. The IRC has technical units at headquarters that drive its global practice areas: malnutrition, immunization, contraception, cash assistance, anticipatory action, early education, infectious disease control, violence prevention, social work and crisis. The Technology for Programs team works with the global practice leads on priority projects. According to Crabtree, these are projects that have identified some way technology can help drive, deliver, measure or scale the program.